**Q: We've moved our whole Confluence integration to the v2 API, so I figure search lives somewhere under `/api/v2/` too. What's the path?**

There isn't one. The Confluence Cloud v2 REST API has no search endpoint, according to the API reference that ships with the confluence plugin in Anthropic's claude-tag-plugins repository. Searching goes through the v1 API under `/rest/api/`, using queries written in CQL (Confluence Query Language).

Three v1 endpoints cover different scopes:

- `GET /rest/api/content/search` searches content: pages, blog posts, attachments and comments.
- `GET /rest/api/search` searches everything, meaning content, spaces and users.
- `GET /rest/api/search/user` searches users only.

An integration built on v2 therefore still calls v1 paths whenever it needs to search. Each of the three takes its query in a `cql` parameter.